Old parish registers are transcribed into family trees by a genealogy app that has just moved to a different Claude model on the Claude API. The developer kept the reasoning depth that had tested best before, expecting the same label to buy the same amount of thinking.

That label is the effort level, set in `output_config.effort` on models that expose an effort parameter, and it does not transfer safely. Default effort differs by model, and the token allocation behind a level such as `medium` can change between models. The earlier result described one workload on one model.

The fix is a fresh effort sweep: replaying the sample registers at each level and comparing pass rate and mean cost. She looks up the new model's own default, starts there, and tests only the levels that the model accepts with the `thinking` setting her code sends.